Amara manages a team building hospital cafeteria ordering software. She has written her own review instructions for Claude and would like a visible status on each pull request, but she worries that turning it on will discard either her instructions or the discussion already on the pull request.

According to the Claude Code Action solutions guide (`docs/solutions.md` in anthropics/claude-code-action), progress tracking, enabled with `track_progress: true`, keeps both. A custom prompt becomes custom instructions while the GitHub context is maintained. All PR details, comments and attachments are included automatically. The status appears as "In progress" with checkboxes. The guide also presents the option as suited to teams migrating from v0.x who miss tracking comments. Amara leaves her `prompt` as written and adds one line under the `with:` block of `anthropics/claude-code-action@v1`:

```yaml
          track_progress: true
```